Case 41 scored zero, and that digit is all the developer of a warehouse inventory agent has. Her script prints a score per case and discards the rest, so learning what the Claude-based agent did means paying for another run.

The harness should save the full trajectory for each (case, rep), where a rep is one repeated trial of a case. A trajectory holds every message, every tool call with its result, and every error. The grader's own inputs and outputs belong in the record too.

No other habit does as much to make an evaluation debuggable. With case 41's trajectory on disk, she can trace the zero without re-running anything and see whether it reflects a fact about the model, such as a wrong stock count, or a bug in the evaluation, such as a grader that received the wrong text.